**`@Claude !status`**

`!status` is a Claude Tag command sent in a Slack thread:

```
@Claude !status
```

Claude responds with a note only you can see, stating whether it's still working and for how long. The check doesn't interrupt the work. If the note says Claude got disconnected, @-mention Claude in that thread and it picks up where it left off, with no restart needed.